# Worked example: initializing a protocol for an "AI heart monitor"

Suppose a researcher using the clinical-trial-protocol skill from Anthropic's `anthropics/healthcare` GitHub repository describes a device only as an "AI heart monitor". The Clinical Trial Initialization Skill, the opening stage of that skill, uses this phrase as its own illustration of a vague device.

**What intake needs.** For a device, Step 2 calls for five items: an official or working device name, a technical description of 2-3 sentences covering what the device is and how it works, the intended use (indication, condition or procedure), the target population (patients, age groups, disease stage), and special considerations such as unique features, novel technology or clinical concerns.

**Whether follow-up is justified.** Clarifying questions are called for in five situations: a vague description or one missing technical details, an intended use that fits multiple clinical scenarios, an unclear primary clinical objective, an ambiguous population or disease stage, and missing key information on how the intervention works. A three-word label plainly falls under the first.

**What the example questions are.**
1. "Is this intended for continuous monitoring in a hospital setting, or for home/ambulatory use?"
2. "What specific cardiac conditions is it designed to detect (e.g., arrhythmias, heart failure, ischemia)?"
3. "Is this for initial diagnosis or for ongoing monitoring of known conditions?"

**What stays unasked.** Claude is instructed to keep to a maximum of 3-5 focused questions on the what and how of the intervention, leaving detailed study design aside. Anything that can reasonably be inferred is skipped, and so are specific endpoints and sample sizes, which later steps gather.